# Design note: the network edge of a Claude apps gateway deployment

**Binding and TLS.** The `listen` block of `gateway.yaml` controls where the Claude apps gateway serves. Our plan keeps the defaults, which are `0.0.0.0` for `host` and `8080` for `port`. The PEM paths `tls.cert` and `tls.key` are optional and apply when the gateway terminates TLS itself. Our load balancer handles TLS, so we leave them unset.

**Client addresses.** The optional `listen.trusted_proxies` field takes the CIDRs or IPs of frontends to trust. Once it is set, the gateway accepts `X-Forwarded-For` from those peers alone and records the real client IP, which it uses for per-IP rate limiting and audit. We apply these rules before adding an entry:

- The last `X-Forwarded-For` entry that the frontend passes on must be one that no developer wrote.
- A frontend that appends the address of each incoming connection meets that test. A frontend that forwards the header exactly as developers send it does not.
- No listed address or range may be one that developers connect from.

**IPv6 formatting.** If a proxy adds a port to an IPv6 address without brackets, we disable its port option. Otherwise the gateway could misread the entry as another address or fail to read it.

**Traffic controls.** Four optional sections of `gateway.yaml` govern the requests themselves:

| Section | Covers |
| - | - |
| `access_control` | IP allow and deny rules |
| `limits` | Request size caps |
| `timeouts` | Upstream time-to-first-byte |
| `rate_limits` | Per-IP sign-in limits |

Because per-IP rate limiting relies on the recorded client IP, we settle `trusted_proxies` before tuning `rate_limits`.